**Link mode for `command`-source plugins in Claude Code**

Link mode changes where a `command`-source plugin loads from. The source's command prints a directory, and in link mode Claude Code loads that printed directory in place. It reaches the files through links in the plugin's cache entry. This differs from the treatment of most marketplace plugins, which Claude Code copies into the cache at install and loads from the copy.